**Q: I'm new to the Claude Security plugin for Claude Code. After I ask it to fix findings, what files do I actually get, and where?**

The fix job puts its products in a `patches/` folder inside the report directory (`<report dir>/patches/`). A script named `patch_artifacts.py` renders them. There are four kinds of file, where `F<n>` is a finding id such as `F1`, and a unit is the entry for one selected finding:

- `F<n>.patch` is the suggested patch itself.
- `F<n>.md` is a note written for each unit, whether it earned a patch or was declined.
- `PATCHES.md` is a one-page index of the whole set.
- `patches.jsonl` holds one machine-readable record per unit.